**Q: I'm new to administering Claude Desktop on 3P. If I switch off persistent approvals for write tools, will I break everyone's scheduled tasks and lock people out of those tools?**

Neither happens. The key in question is `mcpWriteToolsAlwaysAllowEnabled` (boolean, since 19.9903.0), and it concerns MCP tools that are not marked read-only. Turning it off makes the approvals that people saved for those tools stop applying. People can still allow such a tool for one task, and scheduled tasks keep their approvals.

Check the related key `mcpPersistentAlwaysAllowEnabled` as well, because the write-tools setting does nothing while that one is off. In that case scheduled tasks reuse no approvals unless `mcpScheduledTaskApprovalLifetimeDays` is 1 or more.